# Design Note: Data Layer and Transport Layer in MCP (SEP-1319)

**Context.** SEP-1319, a Model Context Protocol (MCP) proposal created on 2025-08-08, addressed a specification in which request data was defined inside the JSON-RPC methods that carried it. Community members were asking for gRPC support, and the proposal identified the tight coupling to JSON-RPC as the main obstacle to writing bindings for gRPC or other transport protocols. Such bindings need request and response messages whose definitions do not depend on a particular transport. Of all its motivations, the proposal treated this one as the most critical.

**Decision.** Request payloads become independent definitions, and RPC method definitions refer to them. This sets an architectural boundary between two concerns:

| Layer | Question it answers | What it is | Example |
| - | - | - | - |
| Data layer | "What" | The transport-agnostic payload definition, representing the core information exchanged | `CallToolRequestParams` |
| Transport layer | "How" | The protocol-specific wrapper that describes how the data is sent | The JSON-RPC `CallToolRequest` object |

**Alternative rejected.** MCP could have kept a separate specification for each transport, for instance one for JSON-RPC and a parallel one for gRPC. SEP-1319 judged the layered design superior, because parallel specifications would bring significant maintenance overhead and a risk of inconsistencies between them.

**Expected outcome.** With the payload decoupled from the remote procedure that transports it, the proposal expected a clearer, more modular and more maintainable specification, and a path for MCP to evolve across multiple transports. It described the separation as the most direct and non-disruptive way to reach those goals.